**Q: I script Claude calls with the `ant` CLI and also have a PHP worker on Amazon Bedrock. Can either get automatic refusal fallback from the client?**

A: The `ant` CLI can't: it doesn't have the client-side refusal fallback middleware (beta), and neither does the Rust SDK.

For the PHP worker, the client matters. The middleware handles only Create a Message calls made through the beta namespace, and the PHP client for Amazon Bedrock (`bedrock-mantle`) has no beta namespace. The PHP client for Microsoft Foundry has the same gap. With either one, you write the retry yourself: check the response for `stop_reason: "refusal"` and send the request to another model from your own code. The middleware itself ships in the Python, TypeScript, C#, Go, Java, PHP and Ruby SDKs.